Telling Claude to omit values that a system prompt says not to reveal does not guarantee that an automatic conversation summary is free of them. Claude Opus 5.6 and Claude Sonnet 5.6 receive such a direction in their default summarization prompt, and confidential values can appear anyway. End users therefore should not see the summary carried in the `compaction` block, which the Messages API produces under beta threshold compaction, enabled by the `compact_20260112` edit.